**Case notes: lower effort and wider scope in three Anthropic teams**

Three examples in Anthropic's Enterprise AI Transformation Guide concern what teams take on with Claude as well as how quickly they finish. Each note records Anthropic's own account.

**Note 1: Engineering.**
*Obstacle:* Building context in unfamiliar code meant hours of manual navigation and copying snippets into Claude.ai.
*Practice:* Engineers now start any development task in Claude Code, from bug fixes through feature development to running analysis. On joining a new team or entering unfamiliar code, they use it to identify the files to modify and the changes required.
*Change in scope:* Anthropic reports that developers now fix bugs and investigate incidents in parts of the codebase they do not know. They would previously have delegated that work because gaining context would take too long.

**Note 2: Revenue Operations (RevOps).**
*Practice:* One RevOps engineer used Claude Code to create automated email systems. These draw first-party usage data from Databricks and turn it into personalized account alerts containing charts and insights.
*Additional system:* Anthropic credits Claude Code with enabling rapid development of Slack notifications that fire when customers create new Anthropic organizations, so that sales teams stay informed in real time.

**Note 3: Marketing.**
*Practice:* During campaign planning, marketing teams have Claude produce multiple creative variations quickly.
*Change in scope:* Anthropic says this helps the teams try different messaging approaches and see which ones resonate with target audiences. The testing happens before resources are committed to production.